Host and co-host changes in a Zoom meeting reach a Linux Meeting SDK app through `IMeetingParticipantsCtrlEvent`, declared in `meeting_service_components/meeting_participants_ctrl_interface.h`. In the Zoom plugin's example, `onHostChangeNotification(unsigned int userId)` runs the `onIsHost` function pointer whenever it is set. The co-host path adds a condition on the `isCoHost` flag:

```cpp
void onCoHostChangeNotification(unsigned int userId, bool isCoHost) override {
    if (isCoHost && onIsCoHost) onIsCoHost();
}
```

Nothing happens in `onUserJoin`, `onUserLeft` or `onLowOrRaiseHandStatusChanged`. The class, from the partner-built plugin's Linux reference in anthropics/knowledge-work-plugins, is `MeetingParticipantsCtrlEventListener`.